# The two halves of a client tool call in the Claude API

A client tool is a tool that your own code runs when Claude asks for it. Each call has two halves: a `tool_use` block in Claude's response and a `tool_result` block in your next request.

When Claude calls a client tool, the response's `stop_reason` is `tool_use`, and its content holds one or more `tool_use` blocks. A `text` block can appear ahead of them, as in this response from `claude-opus-5-6`:

```json
{
  "id": "msg_01Aq9w938a90dw8q",
  "model": "claude-opus-5-6",
  "stop_reason": "tool_use",
  "role": "assistant",
  "content": [
    {
      "type": "text",
      "text": "I'll check the current weather in San Francisco for you."
    },
    {
      "type": "tool_use",
      "id": "toolu_01A09q90qw90lq917835lq9",
      "name": "get_weather",
      "input": { "location": "San Francisco, CA", "unit": "celsius" }
    }
  ]
}
```

The `name` field identifies the tool, and `input` is an object that conforms to that tool's `input_schema`. The `id` is unique to this block and is what links the call to its result.

The answer travels in a `user` message, and its `tool_use_id` repeats that `id`:

```json
{
  "role": "user",
  "content": [
    {
      "type": "tool_result",
      "tool_use_id": "toolu_01A09q90qw90lq917835lq9",
      "content": "15 degrees"
    }
  ]
}
```

Besides `type` and `tool_use_id`, the block accepts an optional `content` and an optional `is_error`, which is set to `true` when the tool failed or the call was invalid. Every `tool_use` block in the assistant's content needs its own `tool_result`, and a failed tool is no exception.

Two approaches cover this exchange. The SDK's tool runner executes the tools and sends their results on your behalf. Handwritten handling is the choice when an application needs custom control over how its tools are executed.